**`claude-mythos-5` and `claude-mythos-5-2`: one-way thinking compatibility**

`claude-mythos-5-2` can read the thinking blocks, the model's recorded reasoning, that `claude-mythos-5` wrote. The reverse is not true.

| Conversation moves | Result |
|---|---|
| Claude Mythos 5 to Claude Mythos 5.2 | Earlier reasoning is kept |
| Claude Mythos 5.2 to Claude Mythos 5 | The API drops the 5.2 blocks, and the request succeeds |

Claude Mythos 5.2 is limited to organizations verified through Anthropic's verification programs.